Offensive testing, in security, means attacking your own systems the way an adversary would. Its aim is for the defenders to find the exploitable paths first. Anthropic used this definition in its May 21, 2026 article on partners building on Claude Opus, where offensive testing at scale was one of three areas of work and covered offerings from Wiz, Palo Alto Networks and CrowdStrike.